MCP 2026-07-28, the Model Context Protocol spec release that went live on July 28, 2026, was described by Anthropic as "one of the most significant spec releases to date." Anthropic also said that work on top of it had started before launch day: companies across the ecosystem had been building on the new spec, alongside the MCP community, since its beta.